**Stalled session or missing tool: where to begin**

An operator who sees a stalled session or a missing tool in self-hosted Claude Managed Agents should ask one question first: is an upgrade or a rollback currently half finished? When the answer is no, the opening move is to make sure the deployment runs the latest release. When the answer is yes, that release check is skipped.